# Design note: deciding where Claude may approve

Claude Approvals (public beta, Team and Enterprise plans, part of Claude Ship) lets a repository scale review to risk through its policy file, `.claude/approvals.yml`. Billing code might need two people, while test fixtures might need one person once Code Review passes. A policy also decides whether Claude posts an approving review, and that choice interacts with GitHub's own rules.

## Option A: Claude approves

Setting `claude: approves` on a rule permits Claude to approve a change that hasn't been reviewed. A team that wants a review first should let Claude approve only when Code Review passes.

The approving review comes from `claude[bot]` in github.com repositories where the Claude GitHub App reports the check. For a pull request opened by `claude[bot]`, it comes from `claude-approvals[bot]` instead, and that requires adding the Claude Approvals GitHub App.

One consequence deserves attention. A GitHub branch rule that requires a single approval can be satisfied by Claude's review, so the pull request may merge with no person having approved it.

## Option B: Claude doesn't approve

The value `claude: comments` means that Claude doesn't approve. To stop Approvals from posting the approving review, the rule needs all of these properties:

- It uses `claude: comments` and has no condition.
- It lives in a root policy file that is enforced.
- It is written for every path.
- It has `nested: inherit` set on it.

This arrangement has one exception: a parent policy file can bypass the rule with `nested: bypass`.